Leftover from a cancelled pilot, a property management firm's tenant-repair bot still has a live path into the work-order server on the office network. The operations lead wants that path closed today and never reopened.

The path is an MCP tunnel, a Claude Platform feature in research preview that routes traffic to MCP servers running in a private network. Archiving the tunnel in the Claude Console does what the lead wants: the tunnel stops accepting connections immediately, and the action is permanent.

An organization admin opens `platform.claude.com/workspaces/default/resources/mcp-tunnels`, selects the workspace that holds the tunnel, opens the tunnel's row menu, and selects **Archive**. Because the effect is instant and cannot be undone, the firm should first confirm that no agent still depends on the work-order server through this tunnel.